Skills over MCP, the beta Anthropic announced on November 24, 2026 that lets an MCP server deliver skills alongside its tools, takes two switches to enable for Team and Enterprise members who sign in with /login. An Owner must turn on the Skills over MCP switch, found in admin settings under Connectors, and also the existing Skills switch. Until both are on, the feature stays off for those members.